Claude Platform on AWS does not carry the web tool limitation that Amazon Bedrock has in Claude Managed Agents (beta). It is listed together with the Claude API, with beta status, all models and no note about missing tools. The note that the built-in `web_fetch` and `web_search` tools are not available is attached to Amazon Bedrock alone.